Sofia, an analyst at a furniture retailer, submitted a group of customer reviews to the Claude API for summarizing. She wants her script to check repeatedly whether the work is done and then collect the output.

In the Claude Message Batches API, checking and collecting are separate calls:

```
GET /v1/messages/batches/{message_batch_id}
GET /v1/messages/batches/{message_batch_id}/results
```

The first call retrieves the Message Batch. It is idempotent, meaning that repeating it has the same effect as calling it once, so her script can use it to poll for completion. To reach the results, she makes a request to the `results_url` field in that response. The second endpoint streams a batch's results as a `.jsonl` file, so that is the format her script needs to read.